Sending one customer comment to `claude-opus-5-6` for classification from Python takes three things: a client created with `Anthropic()`, a Pydantic class describing the expected fields, and a user message containing the comment.

```python
from pydantic import BaseModel

client = Anthropic()


class Classification(BaseModel):
    category: str
    confidence: float
    tags: list[str]
    sentiment: str


feedback_text = "The box arrived dented, though the lamp works well."
response = client.messages.parse(
    model="claude-opus-5-6",
    max_tokens=1024,
    output_format=Classification,
    messages=[{"role": "user", "content": f"Classify this feedback: {feedback_text}"}],
)
```

The class itself goes in as `output_format`. This is a structured outputs request, in which the reply follows a JSON schema, and the Python SDK method that makes it is `client.messages.parse()`.